# How to Build Up to a Sequential Agent Workflow

Anthropic likens agent workflows in general to a manufacturing assembly line, where a skilled worker at each station decides how to handle specific tasks but the overall flow is planned beforehand, even if some steps include dynamic decisions like routing or retries. A sequential workflow is the pattern in which tasks run in a predetermined order. These steps follow Anthropic's March 5, 2026 article on agent workflow patterns.

1. **Try one agent first.** Write the pipeline's steps into the prompt of a single agent. If the result is good enough, stop there. Split into multiple steps only when one agent can't handle the job reliably.

2. **Check that the task fits.** Anthropic recommends the pattern for multi-stage processes where each step depends on the previous output, data transformation pipelines where every stage adds specific value, tasks whose inherent dependencies rule out parallelizing, and draft-review-polish cycles.

3. **Check the reasons to skip it.** Avoid the pattern if a single agent can do the whole task effectively, if agents need to collaborate rather than hand off work, or if the task has to be forced into steps.

4. **Give each stage genuinely different work.** Anthropic's examples are generating marketing copy and then translating it into multiple languages; extracting data from documents, validating it against a schema, and loading it into a database; and content moderation that extracts, classifies, applies moderation rules, then routes.

5. **Expect the tradeoff.** Agents at each stage process inputs, make decisions, make tool calls as needed, and pass results onward. Because step B waits for step A's output, latency rises. Accuracy can improve, since each agent focuses on one subtask.